A dependency-upgrade agent gives its helpers a generous ceiling. Its developer wants careful, correct upgrade plans, but does not want a repository with six affected modules carved into scores of tiny jobs just because the ceiling permits it.

Anthropic's orchestration mode example on the Claude API addresses both wishes in its `MODE_ENTER` reminder, the mid-conversation system message that switches on session-wide subagent fan-out. Its opening sentences read: "Orchestration mode is on: optimize for the most exhaustive, correct answer rather than the fastest one. Use the Workflow tool on every substantive task, sized to the problem's natural decomposition rather than the maximum the tool allows."

The Python example allows up to 200 subtasks per Workflow call, so that cap is a limit rather than a target. Similar wording suits the upgrade agent, on a model and platform that support mid-conversation system messages.